**Q: Since we moved Claude Code sessions behind the self-hosted Agent Proxy, HTTPS git clones get refused. Why?**

Check whether anything allows the git host. Behind the self-hosted Agent Proxy (public beta), a session's request is refused when its host isn't allowed by a Claude Tag bundle or by a directly added connector or domain. A bundle is a named set of access, such as connectors and allowed domains. HTTPS git clones fall under this rule like any other request, unless they use Anthropic-managed git.

So either allow the host through a bundle that applies to the session or a directly added connector or domain, or use Anthropic-managed git. Apart from that, the exception to the refusal is the set of Anthropic hosts allowed by default.